Keeping a speed-up at one stage of software development from being bottlenecked at another is the aim of a blueprint Anthropic wrote for enterprises. It describes plan, design, build, test, deploy and maintain, each fully enabled by AI, and it treated governance and auditability as essential at every step. The material came from experience inside Anthropic and from work with large, regulated enterprises. That blueprint is the AI-native SDLC playbook (SDLC meaning software development lifecycle), which Anthropic's follow-up article of December 17, 2026 described as Claude.com's most popular article.